Jobs for a bioinformatics pipeline-repair agent are killed after 30 minutes in small containers. The team wants to use Anthropic's benchmark results as its target, without knowing how much room those runs allowed.

Anthropic's Terminal-Bench 3 runs on Claude Managed Agents, on August 27 to 28, 2026, were roomier. Each task of this terminal-agent benchmark got 2.5 times its own time limit, from 75 minutes to 20 hours with 5 hours for the median task, and three times its specified memory, from 6 GiB to 96 GiB. Even the shortest allowance exceeded the team's cutoff.

The scores, from version 3.0, are raw pass rates over 148 attempts per model, and single runs swing by 5 to 11 points. They are not comparable with the public Terminal-Bench leaderboard or with the Terminal-Bench 4.0 results in the Claude Opus 5.5 system card.